A request like "refactor this struct" or "find all references to this function" is how a user asks for Go help in Claude Code, in ordinary words. To handle such tasks, Claude draws on the official Go language server, gopls, for understanding the codebase, moving between definitions and references, spotting issues and proposing refactorings. This account of the workflow comes from the listing for Go LSP (gopls), and it applies once that plugin is installed.